Meetings with other external guests have their own limit, in Claude Meetings, on how replies from members' connectors post; it is separate from the limit for meetings with only members and trusted guests. Its possible values in the Claude Compliance API are `"members_choose"`, `"never_post"`, `"require_review"`, `"unspecified"` and null. A `previous_value` of null shows that the organization had not set this limit and the default was in effect. In results from `GET /v1/compliance/activities`, the change is listed in the `updates` of a `ClaudeOrganizationSettingsUpdated` activity as `claude_meetings_reply_limit_guests`.